**No thinking block even at xhigh effort**

Q: I set effort to `"xhigh"` on Claude Sonnet 5.5 with a weather tool, which I assumed guarantees thinking. My Python code crashed because the response had no thinking block. Bug?

A: It isn't a bug. Thinking on Claude Sonnet 5.5 is adaptive, and the model occasionally skips it even at `"xhigh"` effort on a tool-use request through the Claude API. Check for the block instead of assuming it exists, and retry a few times if you need one:

```python
for _ in range(3):
    response = client.messages.create(
        model="claude-sonnet-5-5",
        max_tokens=16000,
        thinking={"type": "adaptive", "display": "summarized"},
        output_config={"effort": "xhigh"},
        tools=tools,
        messages=messages,
    )
    thinking_blocks = [b for b in response.content if b.type == "thinking"]
    if thinking_blocks:
        break
```

All three attempts can still come back without thinking, so handle an empty `thinking_blocks` list after the loop.